**Must I abandon a session once its budget is used up?**

*Long task, nearly finished, and now my follow-up message gets a 400. The session uses async tools and I'd set a budget on it. Start over with a fresh session?*

There's no need to start over. In Claude Managed Agents (beta, header `managed-agents-2026-04-01`), a session with async tools that has reached its budget rejects a `user.message` event with status 400. Raise the budget or remove it, and then send your follow-up again.

Check the units when you pick the new figure, because a Managed Agents budget's amount is in cents. An amount of "500" is $5, so if you meant five hundred dollars, the session reached its limit far earlier than you intended.